Comparing document versions in Claude with Litera begins with an upload and ends with a redline, which is a marked-up view of the changes. The tool list of the Litera connector for Claude has names matching those steps. Its two comparison tools are `compare__compare_documents` and `compare__perform_redline_summarization`, and it also includes an upload tool named `litera__upload_document`.